**Troubleshooting a Python async tool loop on the Claude Messages API**

These entries cover Anthropic's tutorial loop for async tools, which calls `claude-opus-5-6` directly through the Messages API. It answers the slow `run_tests` tool with a running result, does the work in the background, and sends the final output later as a late result.

*Claude says the tests are running and ends its turn.* This is normal. After calling `run_tests`, `claude-opus-5-6` may wait either by calling the `wait` tool or by ending its turn. The loop has to accept both and continue when the turn ends with a call still running.

*The program prints `Claude stopped early: max_tokens`.* This check produces the line:

```python
if response.stop_reason not in ("tool_use", "end_turn"):
    print(f"Claude stopped early: {response.stop_reason}")
    return
```

Increase `max_tokens` in the loop's request, where the tutorial sets 1024, and run the program again.

*The program exits with a 400 error.* Find the error's message in Anthropic's list of async tool errors.

*Resending a saved conversation returns `unexpected tool_use_id`.* One cause is a tool error that ended the loop. When that happens, the program loses Claude's response along with the late results it was about to send, and the calls behind those results remain `running`. Prevent it by answering with a `failed` result whenever a quick tool fails or a slow tool can't start.

*Background work is stopped during an API overload.* The client is created as `anthropic.Anthropic(max_retries=10)`. Those 10 retries generally finish in less than a minute, or take longer when the API says how long to wait. If the final retry fails, or the SDK doesn't retry that error, the loop ends and its cleanup stops the running work. To survive longer, catch overload and connection errors and resend the request while calls are running, using a delay and a limit.